**Confirming every outgoing email on a Team plan**

Priya, a sales coordinator on a Claude Team plan, confirms each email Claude sends and cannot switch the prompt off. Her company added the Microsoft 365 connector before November 9, 2026.

On Team and Enterprise plans, users can't choose Always allow (use without asking) for 11 tools: `outlook_send_mail`, `outlook_forward_mail`, `outlook_send_draft`, `outlook_create_event`, `outlook_update_event`, `outlook_delete_event`, `outlook_respond_to_event`, `outlook_set_vacation`, `teams_send_chat_message`, `teams_send_channel_message`, and `teams_reply_channel_message`.

Priya needs an admin to set the tool to Always allow on or after November 9, 2026. Otherwise she confirms each use until the limit is removed on or after December 9, 2026. Organizations that first added the connector after November 9, 2026 don't have the limit. Organizations that have enabled HIPAA aren't part of these changes to default blocks and limits, so neither route ends the limit for them.